**From sticking point to topic: what "Claude Cowork in an Hour: Where do I start?" covers**

Anthropic's webinar "Claude Cowork in an Hour: Where do I start?" lists five things viewers will learn. The table pairs each with the difficulty it speaks to. Handing off means passing a task to Claude Cowork, and an ask is the prompt that describes the task.

| Sticking point | What the webinar teaches |
|---|---|
| No starting task comes to mind | A few tasks worth handing off today, plus the pattern that makes a task a good fit, so viewers can spot the next ones on their own |
| The result needs to be redone | What a good ask looks like, and the small details that turn "here's a rough start" into "here's the thing, done" |
| Claude lacks context | How to give Claude access to actual work in Drive, email and Slack, so that it uses real context instead of guessing |
| Delegating may not save time | A quick framework for choosing the next task: what is worth handing off, what is faster to do oneself, and how to tell before starting |
| Claude Cowork is an afterthought | One question to ask before beginning any task, so that Claude Cowork becomes the default |

The second and third rows both concern what Claude receives. On the prompt side, the webinar contrasts a request that returns something usable with one that sends the work straight back to the user. On the context side, it deals with access to the places where the user's work already sits.

The remaining three rows concern selection: recognizing a suitable task, weighing it against doing the job personally, and considering Claude Cowork before the work begins.